To find out where a Claude Code plugin came from, read the end of its identifier. A marketplace name there means a marketplace install. The word `inline`, `skills-dir`, `synced`, or `builtin` points to one of the other four routes by which plugins arrive. This trailing piece is the origin in the plugin's `<name>@<origin>` id, which you can see in settings files or by running `claude plugin list --json`.